**Q: I came across something called Subbly Ecommerce Toolkit in the Claude marketplace. What is it for?**

Subbly Ecommerce Toolkit is a plugin listed in the Claude marketplace that connects an AI assistant to Subbly, the ecommerce platform. It covers two kinds of work. The first is running a store: managing products, bundles, subscriptions, customers, orders, coupons and webhooks in your Subbly store. The second is development: building custom storefronts with the Subbly SDK and the Subbly cart widget. The marketplace listing has an "Add to Claude" button for the plugin.